# Forum answer: "Where is the tool runner in the Rust SDK?"

> Our service is written in Rust. A teammate's Ruby prototype lets Claude call tools with almost no loop code. What is the Rust equivalent?

There isn't one. Anthropic's Rust SDK has no tool runner, so tool use in Rust means writing the manual loop, where your code handles tool calls, tool results and conversation management. The tool runner, which is in beta, is offered in the Python, TypeScript, C#, Go, Java, PHP and Ruby SDKs.

Here is what a Ruby prototype for Claude Opus 5.6 looks like in full:

```ruby
require "anthropic"

client = Anthropic::Client.new

class CalculateSumInput < Anthropic::BaseModel
  required :a, Integer, doc: "First number"
  required :b, Integer, doc: "Second number"
end

class CalculateSum < Anthropic::BaseTool
  doc "Add two numbers together"
  input_schema CalculateSumInput

  def call(input)
    (input.a + input.b).to_s
  end
end

runner = client.beta.messages.tool_runner(
  model: Anthropic::Model::CLAUDE_OPUS_5_6,
  max_tokens: 1024,
  tools: [CalculateSum.new],
  messages: [{role: "user", content: "What's 15 + 27?"}]
)

runner.each_message do |message|
  message.content.each do |block|
    puts block.text if block.is_a?(Anthropic::Beta::BetaTextBlock)
  end
end
```

Two conveniences keep it short. First, the `Anthropic::BaseTool` subclass only declares a description (`doc`), its parameters (`input_schema`) and its behavior (`call`), and the Ruby SDK turns the declarations into JSON schema. Second, `tool_runner` executes the tool whenever Claude requests it and sends the result back, leaving `each_message` to display text blocks.

The second convenience is the work that a Rust loop takes on. The manual loop is also the recommended route in SDKs that do have a runner when you need human-in-the-loop approval, custom logging or conditional execution.